Ads by Markifact, a plugin for Claude, lists three items under what is included. The first is a connection named Markifact, which connects to `api.markifact.com`. The other two are components called `ads` and `getting-started`. Running paid ads across platforms falls to `ads`, while `getting-started` covers onboarding and guidance on the plugin's workflow.